**Q: My understanding is that with Claude Sonnet 5.5 I can't take thinking blocks generated under one account and send them back from some unrelated account. Have I got that right?**

You have. A thinking block is the part of a response that holds the model's thinking, and an application may send it back in a later request. With Claude Sonnet 5.5, Anthropic allows that from only two places: the account that produced the blocks, or a linked account. An unrelated account is neither, so it cannot send them back. If you plan to continue a Claude Sonnet 5.5 conversation from a second account and include its earlier thinking blocks, that second account has to be a linked one.